**I authenticate to Claude Platform on AWS with an API key, so nothing gets signed. Why is the client still complaining about a missing region?**

Signing is only one of the two things the region is used for. The Claude Platform on AWS client needs a region to sign requests with SigV4 and also to build the base URL. With an API key you avoid the signing, but the URL still has to be constructed. Since there is no default region, the client fails with an error when it needs one and finds none.

You have two fixes. Supply a region, through `AWS_REGION` or the client option (`aws_region` in Python). Or keep your API key and put a base URL in the `ANTHROPIC_AWS_BASE_URL` environment variable, because that combination requires no region.